**Putting the code behind a bug into the prompt**

For a login bug that touches a database, the code that handles the login, the connection settings, the environment values and the table definition can all go directly into the request. Anthropic's guide "Scaling agentic coding across your organization" does this in its content-rich debugging prompt example for Claude Code. The sample app's login controller appears with the comment `LINE 45 WHERE ERROR OCCURS`, followed by the database configuration, the current `.env` file and the `users` table schema.